**Q: Does an organization's HIPAA configuration change which permission mode Claude Code starts in?**

It does on one range of versions. When the organization has the HIPAA configuration applied and the session is eligible for it, Claude Code v2.1.285 through v2.1.325 uses `default` as the built-in starting mode. That is Manual mode, where Claude asks you before most file edits, shell commands, and network access. Both conditions must hold: the configuration is applied, and the session qualifies.

Versions outside that range follow the ordinary rule for terminal and VS Code extension sessions. That rule gives `auto` with v2.1.283 or later. On earlier versions it gives `auto` on Pro, Max, Ultra, or Team plans in sessions that fetch feature flags, and `default` otherwise.